Short remarks still show up in an incident-triage agent's activity feed, but the longer explanations between log searches vanished when it moved from Claude Sonnet 5 to Claude Sonnet 5.6. The feed prints `text` blocks only.

Those explanations are progress updates, and their location changed. Claude Sonnet 5, Sonnet 4.6, Sonnet 4.5, Sonnet 4, Haiku 5.5 and Haiku 4.5 return them in `text` blocks. Claude Sonnet 5.6 places any update longer than a sentence or two in a `thinking` block, and by default that block has no text. Interfaces that showed updates on Claude Sonnet 5.5 through the `between_tools` thinking type lose them in the move as well.

To recover them, set `display` in the thinking configuration to `"summarized"`, or to `"updates"` with the `thinking-display-updates-2026-08-18` beta header, and print non-empty `thinking` blocks alongside `text` blocks in arrival order.